`UnsupportedProtocolVersionError` is what a Model Context Protocol (MCP) server on Streamable HTTP, revision 2026-07-28, MUST return, together with `400 Bad Request`, when it does not implement the protocol version a client requested. The error lists the versions the server does support. It covers two situations: the requested version is unknown to the server, or the version is known and the server has chosen not to support it.